`trace_rules.py` is the script that the `modernize-verify` command of Claude Code's code-modernization plugin runs, for rewrites and reimagines, to see which business rules the tests name. `$system` stands for the system being verified:

```
python3 "${CLAUDE_PLUGIN_ROOT}/scripts/trace_rules.py" $system --module <module>
```

Once the tests have been re-run, the call adds `--results <the module's result folder>`. Before that point nothing has run, so a rule that a test names reads "named, not run".